One limit applied when Anthropic opened Claude's interaction with external tools and APIs to general availability on May 30, 2024: tool calls could not be made in parallel. The announcement put it as the models being "currently unable to support parallel tool calls," describing the state of things at that date. The models in question were the Claude 3 family.